A cleanup report at a furniture manufacturer claims that every employee has a hand-set Claude cap, which nobody believes. The script counted each row whose `scope` type is `user`. In the Spend Limits API for Claude Enterprise, a row from `GET /v1/organizations/spend_limits/effective` has two fields that can differ: `scope` names the member the row is about, and `source` names the level the limit came from.

```json
{
  "scope": { "type": "user", "user_id": "user_01AbCdEfGh" },
  "source": { "type": "seat_tier", "seat_tier": "enterprise_standard" },
  "spend_limit_id": "spl_01XyZaBcDeFgHiJkLmNoPq"
}
```

This excerpt shows a member whose limit comes from their seat tier. The script should count rows whose `source` type is `user`, which marks a per-user override. To label the report, it can use the row's `actor` object (type `user_actor`, with `user_id`, `name`, `email_address` and a `deleted` flag), along with `currency` and `period`.